Storage in the Claude Files API follows three rules. Each uploaded file may be at most 500 MB. All of an organization's files together may occupy at most 1 TB. And a file, once stored for use in Messages API requests, remains available until it is deleted or, when an optional expiry was set for it, until that expiry is reached.